**Comparison: Three Ways to Get Media Out of a Meeting With the Zoom Windows Meeting SDK**

The zoom-meeting-sdk-windows skill, in the partner-built Zoom plugin of Anthropic's knowledge-work-plugins GitHub repository, has three separate guides on capturing what happens in a meeting with the Zoom Windows Meeting SDK. They differ in what is captured and in what the developer has to manage.

| Guide | File | Subject | Topics covered |
|---|---|---|---|
| Raw Video Capture | `examples/raw-video-capture.md` | Complete video capture workflow | Recording vs Streaming approaches, permission requirements (host, OAuth tokens), audio PCM capture |
| Share Raw Data Capture | `examples/share-raw-data-capture.md` | Screen share capture | Subscribing to `RAW_DATA_TYPE_SHARE`, handling dynamic resolution |
| Local Recording | `examples/local-recording.md` | Local MP4 recording | Permission request workflow, `zTscoder.exe` encoder monitoring, gallery view vs active speaker |

Permissions appear in two of the three. Raw video capture has requirements involving the host and OAuth tokens, while local recording has a workflow for requesting permission.

Each guide also has a concern of its own. The raw video guide weighs Recording against Streaming as approaches and extends to audio in PCM form. For shared screens, the skill instructs developers to subscribe to `RAW_DATA_TYPE_SHARE` and to cope with a dynamic resolution. The local recording guide, whose output is an MP4 file, covers watching the `zTscoder.exe` encoder and the difference between gallery view and active speaker.

The skill files the first two guides under the use case "I want to capture video/audio" and the third under "I want to record meetings".